A travel company generates printable itineraries with an agent. The developer's code sends the goal and its grading criteria, then follows up with a second message saying "go ahead and start", on the assumption that the agent is waiting for a nudge.

That second send should be removed. In Claude Managed Agents (beta), the first event is `user.define_outcome`, which defines an outcome: a task and a rubric for graded revision. The agent begins work on receiving it, so no `user.message` should be sent to kick things off. The event's `description` string is the task itself:

```python
{
    "type": "user.define_outcome",
    "description": "Create a five-day Lisbon itinerary as a printable document",
    "rubric": {"type": "text", "content": RUBRIC_MD},
}
```

One exception exists: a generally worded outcome, such as "fixes the reported bug", needs its report supplied in a preceding `user.message` within the same `initial_events` array.